**Total beginner here. What does Claude get back from `read_page`, and can it ask for just one panel of a long dashboard?**

It gets a list of elements, each tagged with a reference that it can act on later. Output from this member of Claude's browser use tool (`browser_toolset_20260801`) looks like this:

```text
link "Documentation" [ref_1]
textbox "Search docs" [ref_3]
link "Pricing" [ref_5]
```

And yes, reads can be narrowed on large pages in two ways. Passing `filter: "interactive"` returns a focused subtree, and so does passing a container's reference as the `ref` parameter of `read_page`. For your dashboard, once the panel's container has a tag from an earlier `read_page` or `find` call, Claude can supply that tag to read the panel's subtree. Your application runs the browser and produces this output.